# Design note: what the MCP Inspector checks around token requests

An authorization server for the MCP Inspector has to pass certain checks, and its operator should know which requests arrive signed. Three behaviors matter.

**Metadata has to name itself correctly.** During discovery the Inspector compares the metadata's `issuer` with the URL that it was fetched for, following RFC 8414 §3.3. Any difference ends discovery with `Issuer mismatch in authorization server metadata`. This also catches providers whose mismatch is intentional: the multi-tenant `organizations` and `common` endpoints of Microsoft Entra ID name a `{tenantid}` template. A per-server setting, **Skip issuer metadata validation**, exists for servers that you trust.

**Enterprise-managed token requests have transport limits.** In enterprise-managed authorization (`oauth.enterpriseManaged`), a sign-in at the enterprise identity provider (IdP) is exchanged for a grant called an ID-JAG, which is then redeemed at the resource authorization server. The Inspector refuses each token request in that mode unless the endpoint is `https`. The one exception is a loopback host, which may use `http`. Redirects are restricted too: one that remains on the token endpoint's origin is followed, and one that leads to another origin is not.

**DPoP signs the last leg only.** DPoP (RFC 9449) binds a token to a key, and the Inspector offers it per server through MCP's experimental DPoP extension, off by default. Combined with enterprise-managed authorization, it applies unevenly:

| Step | With DPoP on |
| - | - |
| IdP sign-in | Not signed |
| ID-JAG exchange | Not signed |
| ID-JAG redemption | Signed |
| Presenting the resulting token | Accompanied by proofs |

The enterprise IdP therefore sees no DPoP signature in this flow, while the resource authorization server receives one at redemption.